Deletion in the Claude Files API is irreversible: a deleted file cannot be recovered. It becomes inaccessible through the API shortly after the request, although it may persist in Messages API calls that are active and in their associated tool uses. Anthropic's data retention policy governs how files that users delete are deleted. The Anthropic Python SDK call is:

```python
client.files.delete(file_id)
```

It corresponds to the endpoint `DELETE /v1/files/{file_id}`.